**I'm new to this. If a Slack thread has turned into a long, rambling mess, do I need to summarize it before asking Claude Tag for help?**

No summary is needed. With Claude Tag, Anthropic's product for using Claude in Slack, you type @Claude in any thread or channel, however long or messy it is, and Claude picks up the context that everyone there already shares. It reacts to that context, to decisions that were made and to questions still open. Anthropic's example requests include asking Claude to run the numbers, to file a ticket, or to organize a chaotic chat into action items. That last one fits a rambling thread directly.